Every change made to a Claude Enterprise MCP tunnel deployment after its install calls for two pieces of information about the Helm chart in use. So that they are available later, write them down next to the install's `values.yaml` file once the chart is installed. The two values to keep are the chart's version and its digest.